**Bitmovin connector: Stream Lab tools**

The Bitmovin connector for Claude lists three tools for Stream Lab, the part of Bitmovin's platform where, per the marketplace listing, users run tests. Each one starts with the `streamlab_` prefix:

```
streamlab_createStream
streamlab_createStreamTarget
streamlab_deleteStream
```

Two of the names refer to creating something, a stream and a stream target, and the third refers to deleting a stream.